**SEP-2149: agendas and notes for MCP group meetings**

SEP-2149, a Final process proposal for the Model Context Protocol (MCP) created 2025-01-15, governs how Working Groups and Interest Groups publish meeting records. Agendas must be published and publicly available. The agenda itself, or a link to it, should be posted as a GitHub Discussion in the Meeting Notes category of the modelcontextprotocol repository. After the meeting, notes must go into that same discussion within 48 hours. The SEP is preserved as accepted, so it does not show changes made after finalization.